Keeping Claude's chat replies correctly formatted when right-to-left (RTL) writing appears, above all when it sits alongside English or other left-to-right (LTR) content, is the stated job of one skill in the Claude marketplace. Its listing says this covers Hebrew, Arabic, Persian (also called Farsi), Urdu and other RTL languages. The skill is named `rtl-chat`, and it is included in the Rtl Chat Fixer plugin.